Both "Setup token" and "Your own CA" put the certificate authority (CA) key inside the Kubernetes deployment of a Claude Enterprise MCP tunnel. Under either certificate option, anyone who can read the Secrets in the install's namespace can read that key. With "Setup token", the install begins by running the setup component, which saves the CA that it creates and the proxy's server certificate in the Secret named `mcp-tunnel`. With "Your own CA", the key is one that you generated and handed to the setup component in the `tunnel-ca` Secret.